**Q: I figured my coworkers could already see everything I make in Claude Design. They say they can't find my mockup. What gives?**

Every design starts out private to you, so nobody else sees it until you share it. Click "Share," then choose who can open the design and what they can do with it. The people you share with can view it, comment on it, or edit it.

Two limits apply. Sharing settings can't be changed in the Claude app for iOS and Android, so use Claude on web or desktop for that step. Editing by two or more people at the same time is still basic and may not work reliably.